The custom user attribute used for a Claude email domain change under Google Workspace SSO (a method that doesn't work with directory sync, or SCIM) must be filled in for everyone assigned to the Claude app. Its value is the email address on the person's Claude account, or their own address if they have no account yet. A user whose attribute is blank may not be able to sign in. Each new user assigned to the app later needs the attribute filled in too.